A member of a Claude organization who lacks the right to add a connector can ask an owner for it through the "Request" option on that connector's Connectors Directory page. Whether requesting is active from the start depends on the plan: Team organizations have it by default, while Enterprise organizations don't until an Owner enables it. The switch is named "Let members request connectors." Admins other than Owners and Primary Owners can view it without being able to alter it.